A newly hired legal operations manager is preparing the record of this quarter's board meeting. The board approved the record of its last gathering, but she wasn't at the company then and doesn't know when it took place.

The board-minutes skill in the corporate-legal plugin of Anthropic's claude-for-legal repository handles this in its part on previous minutes, which uses standard language approving the minutes of the prior meeting. For the date, the skill tells Claude to look at the board calendar in the plugin's configuration file, `~/.claude/plugins/config/claude-for-legal/corporate-legal/CLAUDE.md`, and to pull it from there if it is available.

If the date is not available, Claude is to leave this marker in the draft:

```
[DATE OF PRIOR MEETING]
```

The manager will therefore see either a date taken from the board calendar or a visible blank that she fills in once she has confirmed it.